Your default branch and release branches need GitHub branch rules before Claude is allowed to work on a bot's pull requests. Two identities should stay off the bypass lists: the Claude GitHub App, and the git identity of the runner in any self-hosted environment. The reason is the push access of a PR Steward session, which extends to every branch in the repository that GitHub permits the Claude GitHub App to push to.